**My understanding is that `relay authenticated` confirms our Claude Enterprise MCP tunnel's domain and certificate are correct. True?**

No, it confirms less than that. When the tunnel client logs `relay authenticated`, Anthropic has accepted the connect token. A healthy result is a set of those lines naming your routes, with `at capacity` absent from the output. The lines are not proof that the connection is up at this moment, and they don't establish that the domain or certificate is right. Once a server has a connector, add a real test: have a member of your organization ask Claude to call one of the connector's tools, then look for `request completed` in the `mcp-proxy` log.